`provider` is a field of the `claude_desktop_deployment_configuration_updated` activity, which Anthropic's Compliance API (`GET /v1/compliance/activities`) logs when an administrator creates or replaces the organization's Claude Desktop deployment configuration. The field names the inference provider that the configuration selects after the update. It takes one of six values: `"bedrock"`, `"foundry"`, `"gateway"`, `"mantle"`, `"vertex"` or `"unspecified"`.